**Worked example: the user search tool**

Anthropic's mcp-builder skill (anthropics/skills repository) contains a complete Model Context Protocol (MCP) server for a made-up Example Service. It belongs to the Node/TypeScript guide for v1 of `@modelcontextprotocol/sdk`, which is intended only for projects already on v1.

The search tool's input is described by `UserSearchInputSchema`, an object schema written with Zod, a runtime validation library. It ends in `.strict()`, which forbids extra fields.

| Field | Rule | Default |
|---|---|---|
| `query` | string, 2 to 200 characters | none |
| `limit` | integer, 1 to 100 | 20 |
| `offset` | integer, at least 0 | 0 |
| `response_format` | `z.nativeEnum(ResponseFormat)` | markdown |

A call that supplies only a valid `query` therefore asks for at most 20 results, skips none, and receives markdown. A one-character query fails with "Query must be at least 2 characters".

Registration takes a name, a configuration object and a handler:

```typescript
server.registerTool(
  "example_search_users",
  {
    title: "Search Example Users",
    description: `[Full description as shown above]`,
    inputSchema: UserSearchInputSchema,
    annotations: {
      readOnlyHint: true,
      destructiveHint: false,
      idempotentHint: true,
      openWorldHint: true
    }
  },
  async (params: UserSearchInput) => {
    // Implementation as shown above
  }
);
```

Two shared helpers are defined for tools to use. The generic `makeApiRequest<T>` calls axios with a 30000 ms timeout and JSON `Content-Type` and `Accept` headers. `handleApiError` turns failures into messages: 404 becomes resource not found, 403 permission denied, 429 rate limit exceeded, and the `ECONNABORTED` code a request timeout. The file also sets `CHARACTER_LIMIT = 25000`, the maximum response size in characters.